A platform engineer named Ravi supports five internal agents built on the Claude Agent SDK. Each needs the same bundle: a few skills, a specialized reviewer agent, some custom code that runs at set moments, and a connection to an outside data source. He has been copying those pieces into every project one by one, and the copies are drifting apart.

Plugins are the Agent SDK capability for this. A plugin packages skills, agents, hooks, and MCP servers together. Hooks are custom code run at key points in the agent lifecycle, and MCP servers connect external tools and data sources via the Model Context Protocol. In the Agent SDK, plugins are loaded by local path. Ravi can gather his shared pieces into one plugin and have each Python or TypeScript agent load it from its path on disk.